A freelance travel writer keeps years of trip notes in Wander and is tired of copying passages into a chat window whenever she wants Claude's help with an article. She would like Claude to look through those notes itself and write new ones back.

The Wander.md plugin covers this. It is listed in the Claude marketplace at claude.com/marketplace/plugins/wander-md, and its one-line description reads: "Search, read, create and edit notes in Wander." Those four actions match her needs, since she wants old notes found and opened, fresh drafts saved as notes, and existing ones revised.

To get it, she opens the Wander.md listing and selects "Add to Claude", a link that opens in a new tab.